The `file` resource seeds a Claude Managed Agents session with a file. Setting it up takes two steps: upload the file through the Files API, then attach it to the session in this shape:

```
{type: "file", file_id, mount_path}
```

Here `file_id` refers to the uploaded file and `mount_path` says where it is mounted. A file seeded this way is read-only.